The Read and Send iMessages extension, available in Claude for Desktop on a Mac, is worth adding as the first step of gift shopping with Claude. After installing it, the user asks Claude to look through messages for gift hints before starting on anything else. The reason for this order is that good ideas may already be buried in conversations from months ago.